**Publishing an MCP server under your own domain name**

To have a server appear in the official MCP (Model Context Protocol) Registry under a domain rather than a GitHub account, the publisher writes the domain backwards at the start of the name in `server.json`. The domain `example.com` becomes `com.example`, and the name `io.modelcontextprotocol/everything` shows the same reversal in practice. This reverse-DNS naming, written as `com.example.*/*`, is mandatory for anyone using domain-based authentication. The registry is in preview, so breaking changes may still occur.